**`object`, `data`, `model`, `usage`: top-level fields of an embeddings response**

These four fields make up the JSON that the Atlas Embedding and Reranking API returns for a Voyage AI embeddings request. This is the response for two inputs, with the vectors shortened:

```json
{
  "object": "list",
  "data": [
    {
      "object": "embedding",
      "embedding": [-0.013131560757756233, 0.019828535616397858 /* ... */],
      "index": 0
    },
    {
      "object": "embedding",
      "embedding": [-0.0069352793507277966, 0.020878976210951805 /* ... */],
      "index": 1
    }
  ],
  "model": "voyage-4",
  "usage": {
    "total_tokens": 10
  }
}
```

Each `data` entry holds an `embedding` list of floats and an `index` that begins at 0. Token usage is reported as `usage.total_tokens`, and `model` names the model.